**Q: Hi all! Everyone says Claude keeps working on the server after you disconnect, but on our Linux box my Claude Desktop SSH session dies whenever my connection drops. What should I check?**

Check whether the host ends a user's processes at logout. On such hosts, Claude Desktop's remote server and the Claude Code engine both end along with the SSH connection that started them, so a running turn (Claude's work until it finishes responding) can be lost.

Linux hosts behave this way when systemd-logind's `KillUserProcesses` is `yes` for the SSH user. The fix belongs to the host's administrator: ask them to exempt your user, for example with `KillExcludeUsers`, so that your SSH remote sessions keep running after the connection ends.